Only a few teams at Hannah's robotics startup have active Claude Code settings, so she is puzzled when the API says the organization has too many settings documents.

The error is `settings_document_limit_exceeded`, HTTP status 400, from the beta Claude Code Managed Settings API. The limit on settings documents counts unused ones too, which can explain her surprise. An owner can remove unused documents in claude.ai. Deleting an RBAC Group's settings or clearing the default settings also frees a document, provided nothing else uses it:

```
DELETE /v1/organizations/claude_code/managed_settings/rbac_groups/{rbac_group_id}
```

There is an exception. None of these remedies works once the organization has also reached its settings history limit, a separate cap on stored versions of its settings documents. At that limit, Hannah would have to contact support.